**How a withheld secret can still reach Anthropic**

Anything a Claude Code session reads can reach Anthropic, for example through its transcript. So a credential can get there if a service echoes it in a response to the session, or if a call using the proxy's cloud identity returns it. Outside those cases, the self-hosted Agent Proxy keeps back its cloud identity credentials. It does the same for secrets-file secrets and Google Cloud ID tokens it creates, provided the entry has no Anthropic host in `allowed_hosts`.